An answer that was longer than the reference, or phrased differently, could still earn `<is_correct>true</is_correct>` as long as the core information survived with no critical omission or contradiction. One answer about deploying a model through AWS Marketplace and SageMaker Studio broke the steps down in more detail than the reference and still passed. This substance-over-wording grading came from Claude 3.5 Sonnet, acting as judge of Claude 3 Haiku's answers in the recorded end-to-end evaluation of Anthropic's Claude Cookbook retrieval augmented generation (RAG) guide, published in July 2024.